**Migration plan: from a hand-built Kubernetes install to the server Helm chart, with HashiCorp Vault**

A team runs self-hosted Claude Managed Agents from its own Kubernetes manifests and keeps the secrets of vault credentials in HashiCorp Vault. It wants to adopt the server Helm chart, and the Vault login has to change as part of the move.

*Current state.* The server pod has a service account token, so the `secret_store` block logs in with the `kubernetes` method:

```yaml
kubernetes: { role: cma-server }
```

The Vault Kubernetes role is bound to the server's namespace and service account. It is not bound to `cma`, which is the namespace of the sandboxes.

*Why the login changes.* Pods created by the chart receive no service account token, which leaves the `kubernetes` method with nothing to log in with. The `approle` method does work with the chart. A block sets exactly one of `approle`, `kubernetes` and `token_file`, so the new method replaces the old one.

*Steps.*

1. Store the AppRole secret ID under the key `secret-id` in a Kubernetes Secret in the server's namespace.
2. Set the chart value `server.extensionFiles.secretName` to that Secret's name. The chart mounts every key as a file under `/run/cma-server/extension-files/`.
3. Swap the `kubernetes` line for this:

```yaml
approle:
  role_id: <role-id>
  secret_id_file: /run/cma-server/extension-files/secret-id
```

4. Leave `type` and `prefix` alone, and keep `address` on the same Vault. If they change, the server stops finding the secrets that it wrote earlier until the old values are restored.

*Verification.* Run `cma-server validate-store -config /etc/cma-server/config.yaml` as a Job under the server's service account, with the server's environment. The migration goes ahead when the last line says `pass` and the exit code is `0`.